**`/compact` and `/clear` after `Prompt is too long`**

`/compact` and `/clear` are the two Claude Code commands for recovering from `Prompt is too long`, the error raised when the conversation and attached files exceed the model's context window. `/compact` summarizes earlier turns to free space, and `/clear` starts fresh. If `/compact` replies `Not enough messages to compact.`, the conversation is a single exchange with nothing earlier to summarize. In that case, run `/clear` and resend with less pasted text or smaller attachments, or cut down the tool definitions and memory files.